Two colleagues building a peer table disagree: one divides by the past year's results, and the other by what analysts expect for the coming year. The initiating-coverage skill's valuation reference, in the equity-research plugin of Anthropic's anthropics/financial-services repository, tells them to calculate trading multiples on both bases. Last Twelve Months (LTM) is the historical basis. Next Twelve Months (NTM) is the forward-looking basis, and the reference marks it as preferred. The NTM figures come from consensus estimates, which the reference lists among the required data for each comparable company. Its own worked example follows the preference, applying an 11.0x EV/EBITDA multiple to a target's NTM EBITDA of $500M. The colleagues should therefore compute both versions and favor NTM.